# Distance and Timing: Two Reasons an Identical Prefix Can Miss the Claude Prompt Cache

Matching bytes are necessary for a prompt cache hit on the Claude API, but they are not sufficient. The cache stores a prompt prefix up to a *breakpoint*, a block marked with `cache_control`. A later request benefits only if the stored entry is close enough to be found and already available to read.

## Distance

A breakpoint searches backward for an earlier entry and stops after 20 positions. When one turn adds more than 20 positions, as a long sequential tool loop or a large number of text and image blocks can, the next request's breakpoint does not reach the previous entry. The miss is silent.

Positions and blocks are not always one to one. The Claude API treats an unbroken run of `tool_use` blocks as a single position and treats an unbroken run of `tool_result` blocks the same way. Many parallel tool calls in one turn therefore leave the previous request's entry inside the window, while calls made one after another can still push it out.

## Timing

An entry cannot be read until the response of the request that writes it begins streaming. If N requests with an identical prefix are sent in parallel, each pays full price, since none can read an entry that the others are still writing.

Staggering solves this for fan-out work. The application sends a single request, waits for its first streamed token, and then releases the other N-1, which read the entry that the first request just wrote. Waiting for the complete first response is unnecessary.